`SELF_HOSTED_AGENT_PROXY_ACCEPT_INLINE_SECRETS=false` makes Claude Code's self-hosted Agent Proxy refuse secrets saved in your organization's settings, and it has two limits. First, Anthropic still stores what you save in those settings. Second, by default, checks still carry the values that your sessions' own requests hold. Examples of such values are cookies, API keys in headers other than `Authorization`, and tokens in query strings.